A greenhouse operator named Ruben built a small remote MCP server that reports sensor readings. It has no user accounts and no login page; it checks one API key and nothing else. He was about to bolt on an OAuth server just so that Claude could reach it.

He does not have to. For a remote MCP server that authenticates with a fixed credential rather than OAuth, a Claude custom connector uses request header authentication, whose authentication type is `static_headers`. The person who adds the server by URL enters the API key or bearer token once, and Claude sends it in a request header on every call. The option is available on Free, Pro, Max, Ultra, Team, and Enterprise plans. OAuth 2.0 remains the route when each user should sign in to the service with their own account.